A pull request review can be divided into checks on comments, tests, error handling, types, project guidelines and clarity. In the order of those checks, the agents that perform them are Comment Analyzer, PR Test Analyzer, Silent Failure Hunter, Type Design Analyzer, Code Reviewer and Code Simplifier. These six make up the PR Review Toolkit, a plugin in the Claude plugin marketplace.